Compounding value, in Anthropic's Founder's Playbook, is a loop driven by user data. As users interact with a product they generate behavioral signals, such as which outputs they accept and which they reject, and those signals inform the roadmap. Each improvement makes the product more useful, which drives more usage, which creates more feedback, which drives more improvement. The playbook argues that this data is time-locked, context-specific and impossible for a copycat to recreate.